**A migration checklist that skipped the instructions**

A hotel group's guest-messaging service is about to switch to a newer Claude model on the Claude API. The checklist covers the model name and tests, while the long system prompt, written for an older model, is set to carry over untouched.

That prompt is a cost item. Text written for an older model makes a newer one over-work. In Anthropic's support-desk evaluation, prompts carried over unaudited cost noticeably more per ticket on the newer model with no change in accuracy. The audited versions were cheaper and, in one migration, more accurate.

The `prompt-audit` subcommand of the `/claude-api` skill audits prompts, skills and tool descriptions for dated text, then delivers a report and a proposed diff. It can be skipped when the prompt surface is small and recently audited, which does not describe this hotel's prompt.